A developer running a bedtime-story generator on the Claude API wants a lower bill for its long style guide. She hesitates to reuse anything between requests, fearing that children will get a replayed story or that the writing will get worse.

Prompt caching does not touch output token generation. It lets the API resume from an input prefix that was already processed, and the response is identical to what she would get with caching unused. She can turn on automatic caching with one top-level `cache_control` field, here in the Python SDK:

```python
import anthropic

client = anthropic.Anthropic()
style_guide = "..."  # long style guide text

response = client.messages.create(
    model="claude-opus-5-6",
    max_tokens=1024,
    cache_control={"type": "ephemeral"},
    system=style_guide,
    messages=[{"role": "user", "content": "Tell a story about a sleepy fox."}],
)
```

The benefit appears as reduced processing time and cost, provided the cached content reaches the minimum token count for the model and platform.